A domain in `allowed_domains` or `blocked_domains` for the Claude Managed Agents web tools matches that host and all of its subdomains. Listing `example.com` therefore covers `docs.example.com`. Coverage runs downward only: `docs.example.com` reaches neither its parent `example.com` nor its sibling `api.example.com`. The `www.` prefix gets no special handling and counts as an ordinary subdomain.

```json
{
  "type": "web_fetch",
  "name": "web_fetch",
  "enabled": true,
  "allowed_domains": ["example.com"]
}
```

With this entry, `web_fetch` can reach `example.com`, `www.example.com` and `docs.example.com`.